**We serve `claude-opus-4-7` on our LLM gateway, and each team's key is restricted to certain models. Does that matter for Claude for Outlook?**

It does. Serving the model is one step, and letting users' tokens call it is another. On a gateway that uses `gateway_api_format: anthropic` and limits each key or team to a list of models, your IT team has to add the Outlook-supported model ID, here `claude-opus-4-7`, to that list. Some gateways return HTTP 401 when a key or team isn't allowed to call the model, and Outlook then shows an error starting "Your organization's gateway didn't allow this request (HTTP 401)." Logging out doesn't help in that case, and it deletes saved Outlook conversations.